Two fields called `Model` appear in a Go request that gives Claude an advisor, and each has its own role. The outer one, on `anthropic.BetaMessageNewParams`, selects the executor. The inner one selects the advisor, which must be greater than or equal to the executor to avoid a 400 error. That inner field belongs to `anthropic.BetaAdvisorTool20260301Param`, the Claude API Go SDK's type for the beta advisor tool, which also needs `anthropic.AnthropicBetaAdvisorTool2026_03_01` in `Betas`.

```go
Model: "claude-sonnet-5-6", // outer: executor
Tools: []anthropic.BetaToolUnionParam{
    {OfAdvisorTool20260301: &anthropic.BetaAdvisorTool20260301Param{Model: "claude-opus-5-6"}}, // inner: advisor
},
```